**Ask an integrator: "My retry succeeded, so did it keep the model's reasoning?"**

*"Our Java service runs long sessions on Claude Fable 5.2. Some turns are retried on one of its permitted fallback targets, and we occasionally roll a session back to Claude Fable 5.1. Nothing errors. Can we assume the reasoning came along?"*

No. A successful response tells you nothing about that. Reasoning lives in thinking blocks, and those written by Claude Fable 5.2 or Claude Mythos 5.2 can be read by just one model outside that pair: Claude Opus 5.6. For a turn on anything else, the Claude API leaves them out. Your fallback retries fall under this rule, since a retry on a fallback target is a turn on another model, and it loses Claude Fable 5.2's reasoning unless that model can read the blocks.

Your rollback is the same story. Claude Fable 5.1 can't read the newer blocks, so the API drops them, doesn't bill you for them, and completes the request normally.

To see the drops, send the `thinking-binding-controls-2026-08-01` beta header. The response then names each dropped block in a top-level array called `input_transformations`. In Java the field is `inputTransformations`, a spelling shared with PHP; C# and Go developers read `InputTransformations`. The array also lists blocks dropped by the `"drop_block"` setting, which discards blocks whose preceding content was edited, so a service using that setting has two possible causes for an entry.

Leave your stored history intact. Send the whole conversation on every request as the session switches models and returns, and let the API handle the unreadable blocks.